**Q: We're swapping a certificate authority on our Claude Code self-hosted Agent Proxy. My plan was to restart the proxy with the new files and fix the runners after. Any problem with that?**

The order is backwards: trust comes first, whether you replace the serving CA or the interception CA.

Add the new CA beside the old one on every runner, and check the new CA's fingerprint. Then replace the runners that are already running, so that each runner starts with both CAs. Replacing a running runner interrupts its sessions. Restart the proxy with the new files only after those steps are done.

The old CA stays on the runners until a session has worked through the proxy with the new files.